**Q: Is there a Claude Code hook for after compaction finishes? And can it reject a summary I don't like?**

Yes to the first, no to the second. PostCompact is the hook event that Claude Code runs once a compact operation has completed. It exists so you can react to the newly compacted state, for example by logging the generated summary or updating some external state.

PostCompact hooks have no decision control, so they can't veto the result. Claude Code also discards the `systemMessage` and `continue` fields if a PostCompact hook returns them in its JSON output. To stop a compaction, use the PreCompact event instead, which runs beforehand and can block by exiting with code 2.